# Decision guide: getting email and group claims into a Claude apps gateway

A Claude apps gateway works with any identity provider (IdP) that complies with OpenID Connect (OIDC), serves `/.well-known/openid-configuration` (HTTPS in production), supports the authorization-code flow, and supplies the user's `email` and optionally `groups`. Those claims can arrive in the id_token or, with `oidc.userinfo_fallback: true`, from the userinfo endpoint. How you obtain them depends on the issuer in `gateway.yaml`.

**Okta org authorization server** (an issuer like `https://example.okta.com`). Its id_token may leave out `email` and `groups`, so turn on `oidc.userinfo_fallback: true`. If you want groups, add `oidc.scopes: [openid, profile, email, offline_access, groups]` and permit those groups in the app's groups claim filter.

**Okta custom authorization server** (an issuer like `https://example.okta.com/oauth2/default`). The work is on Okta's side: configure the server so that the id_token includes `email` and, if needed, `groups`.

**Microsoft Entra ID** (`https://login.microsoftonline.com/<tenant-id>/v2.0`). Choose between two routes:

- Add a groups claim to the app registration. By default Entra sends group Object IDs, and in that case the IDs are what belong in `managed.policies.match.groups`.
- Define and assign App Roles, then set `oidc.groups_claim: roles`. Choose this when you want names a person can read.

**Google Workspace** (`https://accounts.google.com`). No groups appear in Google's id_token. The choice depends on how finely you need to divide users:

- To use group-based `allowed_groups` or `managed.policies`, configure `oidc.google_groups`.
- If the email domain is enough, leave it out. Gate membership with `oidc.allowed_email_domains` and assign policies with `managed.policies.match.email_domain`.